**I've triple-checked every env var in my pod, and Anthropic still denies the federated login. What's the usual suspect on the Kubernetes end?**

Look at the signing keys. For Workload Identity Federation (WIF) with the Claude API, the most common Kubernetes-side cause of a failed exchange is a JWKS key mismatch. The JWKS is the key set that Anthropic uses to validate the signature on your pod's token.

If your federation issuer uses `inline` keys, which you pasted in yourself, fetch the current set from inside the cluster:

```bash
kubectl get --raw /openid/v1/jwks
```

Update the issuer with the contents of the returned `keys` array, leaving out the `{"keys": [...]}` wrapper. Keeping inline keys current is your job when the cluster rotates its service account signing key, and exchanges fail with a signature error until you do.